**Runbook: the day the transparency log's ECDSA key is replaced**

Use this runbook when Anthropic announces a successor to the ECDSA key that signs checkpoints for the Access Transparency transparency log. The log is in beta and is read through the Compliance API. A checkpoint is the signed statement that commits to all log entries so far, and the switch date is the day the new key takes over.

**During the notice period**

1. Read the "Published key fingerprints" table in Anthropic's documentation. A planned key appears there no fewer than 30 days before it signs its first checkpoint.
2. Expect the key in `log_keys` from `GET /v1/compliance/transparency_log/keys` as well, since a planned rotation lists it there during the notice period.
3. For a verifier you maintain yourself, add both the new fingerprint and its switch date before that date arrives.
4. For `axt-verify`, Anthropic's verification tool, schedule the upgrade for the switch date itself, which is when the matching release is published.

**What Anthropic does on the switch date**

- Signing moves to the new key.
- The `axt-verify` release carrying that key comes out.
- Every organization's latest checkpoint is reissued under the new key, even for a log with no new entries.

**What you do on the switch date**

Install the new `axt-verify` release and run it. An older release cannot pick up the key by itself, because keys are built into each release and none is read from the API. A release that lacks the key in use exits with status `1` until you run the one that matches.

**Afterward**

The retired key stays in the published table together with its service dates.